**Q: The deprecation notice for `inferenceGatewayAuthScheme: "auto"` is gone from Claude Desktop. Does that mean the old value is supported again?**

No. Claude Desktop stopped accepting it on October 7, 2026, along with several other older spellings in managed configuration:

- header maps written as a string or list;
- `inferenceGatewayAuthScheme: "auto"`;
- `ask-session`;
- the older `managedMcpServers` entry forms;
- the `orgPluginSettings` record form.

Claude Desktop v2.37337.1 (2026-10-13) then removed the deprecation notices for these spellings. From that release, such a value was reported like any other invalid value, with no special notice. Search your configuration for all five forms; the changelog entry for v1.40609.0 lists these spellings.